A site reliability engineer at a retailer worries about a single point of failure. One process starts machines for queued Claude Code sessions, and if its host goes down, nothing gets started. She assumes a second copy would need leader election or a shared lock.

It needs neither. In Claude Code self-hosted environments (public beta on Team and Enterprise plans), that process is the orchestrator, `claude self-hosted-runner orchestrator`, which polls Anthropic for spawn requests and runs the `spawn-runner` hook. It keeps no state between polls, so two or more replicas can run against the same environment for availability. Each spawn request is claimed server-side by exactly one replica.

One setting has to match across the copies. All replicas must use the same `--expected-spawn-seconds` value, which is the server-side lease on the time from spawn request to runner registration.